Working on a remote piano-lesson page, a junior engineer asks for the teacher's picture in code, gets no error, and still sees nothing on screen. She wonders which step puts the picture into the page.

In the Zoom Video SDK for Web, as described by the Zoom plugin in Anthropic's knowledge-work-plugins repository, showing a participant takes two steps. First the app awaits `attachVideo` on the media stream, passing the participant's `userId` and a quality value such as `VideoQuality.Video_360P`. That call returns an element. The app then adds that element to the page itself, with `appendChild` on a container:

```javascript
const element = await stream.attachVideo(user.userId, VideoQuality.Video_360P);
container.appendChild(element);
```

The `stream` object comes from `client.getMediaStream()` and is available only after the session has been joined, so both lines belong after `await client.join(...)`.